When an executor model consults its advisor model several times in one Claude Messages API conversation, the transcript that the advisor reads is not prompt-cached by default. To cache it between those calls, supply an object with `type` set to `"ephemeral"` and `ttl` set to `"5m"` or `"1h"`. It goes in the `caching` field of the beta advisor tool; `null` leaves the feature disabled.

```json
{
  "type": "advisor_20260301",
  "name": "advisor",
  "model": "claude-opus-4-8",
  "caching": {"type": "ephemeral", "ttl": "1h"}
}
```